**Glossary: translating `ccr_agent_proxy_` event names**

Event names in the Activity Feed use vocabulary that differs from the words an administrator sees in Claude Tag. These entries cover changes made in claude.ai or through the Claude Tag API, a beta for Claude Enterprise organizations only.

**Agent.** A Slack channel or a Slack workspace.

**Proxy profile.** A Claude Tag Bundle. Three events use the term. `ccr_agent_proxy_profile_bound` means that a Bundle was attached, and it is the single event that an attachment through the API records. `ccr_agent_proxy_profile_unbound` means that a Bundle was detached. `ccr_agent_proxy_profile_updated` means that its instructions, repositories, or plugins changed.

**Proxy credential.** A credential in a Bundle. Its four events are:

- `ccr_agent_proxy_credential_created`: it was added.
- `ccr_agent_proxy_credential_updated`: its name, hosts, or `auth` changed.
- `ccr_agent_proxy_credential_rotated`: its secret was replaced outside the API.
- `ccr_agent_proxy_credential_deleted`: it was deleted.

**Proxy rule.** One of two things: a domain entry, or the hosts and paths that get a Bundle credential. Because of the double meaning, `ccr_agent_proxy_rule_created` and `ccr_agent_proxy_rule_deleted` appear when either a domain entry or a credential is added or deleted. `ccr_agent_proxy_rule_updated` appears when a domain entry changes, or when a credential's hosts or paths do. A credential that is added, deleted, or given different hosts produces a credential event and a rule event together.

**`profile_id`.** The field that says which Bundle an event concerns. Every event defined above begins with `ccr_agent_proxy_` and holds the Bundle's `id` there, with the exception of some replaced secrets.